**I keep seeing "MHS" mentioned alongside Claude. Going by the name, I assumed it's a standard for the chips or servers that AI models run on. Is that right?**

No. The hardware in the Model Hardware Standard (MHS) is the equipment that an AI agent controls. Anthropic describes MHS as a shared specification for AI agents to safely operate physical devices, specifically lab and manufacturing devices. Microscopes, liquid handlers and robotic arms are the examples Anthropic gives. The Claude changelog announced MHS on Aug 27, 2026 as a research preview labeled Beta, with access by application.